Public scores for a newly released model reveal little about how it will perform on one scientist's research. A repeatable, personal test answers that question in minutes by measuring the tasks the scientist cares about. Building such a benchmark is the goal of "Set benchmarks for the progress that matters to you", the last section of AI Fluency for Scientists, a Claude Academy course in beta.